**Q: I mostly work in Claude Console. Do I have to go over to claude.ai to check how our verified domain is being used?**

You can do it from Claude Console. Go to the Identity and access section at platform.claude.com/settings/identity, then click "Domain memberships" in the Domains section to view information about your verified domains and their usage across Claude organizations. The details can be downloaded as CSV or JSON.

The page depends on having a parent organization, the entity that stores single sign-on settings, and Console organizations don't get one automatically. If you can't open the page, an Owner on your Team or Enterprise plan can initiate a merge to link your Console organization. Without a Team or Enterprise plan, contact the Sales team to request a parent organization.